Ten seconds of pretend work can be cut short in Anthropic's Python example of an async tool loop, a program that runs Claude's slow tool calls in the background through the Messages API. The stand-in `run_tests` spends that time waiting on a signal. If the signal never comes, it returns a test summary. If it does come, the run fails with "The test run was stopped." The signal is a `threading.Event` named `stop`.

```python
stop = threading.Event()

# inside run_tests
if stop.wait(timeout=10):
    raise RuntimeError("The test run was stopped.")
```